Users of a product that incorporates Anthropic's API(s) and gives minors direct access must be told that they are interacting with an AI system and not with a human. The organization offering the product is the party that must make this known. Anthropic's Guidelines for Organizations Serving Minors state the obligation under "Disclosure Requirements," alongside additional technical measures and regulatory compliance.